**When an MCP server answers a listen request but never confirms it**

A modern-era (2026-07-28) MCP server confirms a resource subscription by sending `notifications/subscriptions/acknowledged`. Suppose the server instead returns an ordinary result for `subscriptions/listen` and that notification never follows. The MCP Inspector will not send the request again in this situation. It reports the problem on the stream-status badge in the header of its Subscriptions list, where the text becomes `Not acknowledged`.